**Opening the Claude for Desktop MCP configuration on Linux, macOS and Windows**

A folder named `Claude` holds Claude for Desktop's configuration on every platform, but its parent differs: `~/.config` on Linux, `~/Library/Application Support` on macOS, and `$env:AppData` (PowerShell) on Windows. The file inside it that lists Model Context Protocol (MCP) servers is `claude_desktop_config.json`. With VS Code installed, these commands open it.

Linux:

```bash
code ~/.config/Claude/claude_desktop_config.json
```

macOS:

```bash
code ~/Library/Application\ Support/Claude/claude_desktop_config.json
```

Windows:

```powershell
code $env:AppData\Claude\claude_desktop_config.json
```